**Q: My colleague says our history rewriting must be valid, since Claude Opus 4.8 accepts it in production every day. Is that evidence for Claude Opus 5.6?**

It proves nothing about Claude Opus 5.6. That model's requests go through a prefix check: when a thinking block is returned, the API verifies that the `system` prompt, `tools`, and earlier messages are unchanged, and by default a mismatch returns a "bound to a different conversation" 400 error.

The check never runs on Claude Opus 4.8, nor on Claude Opus 5, 4.7, 4.6, 4.5, 4.1, or Claude Sonnet 5. Claude Opus 5.5 and Claude Sonnet 5.5 aren't reliable witnesses either, because the same request might return no error there. To catch your edits, run the prefix check test on Claude Opus 5.6.